Getting the correct `anthropic-beta` header onto a Claude API request can be left to the tooling when working from a shell. In the Anthropic CLI, invoked as `ant`, the right header value is set automatically, with no manual step. What triggers this is the `beta:` prefix at the front of the subcommand name.